A bike-share operator logs its remaining request allowance after every call that manages Claude in Slack. Some error responses include the numbers and others leave the log column blank, which the developer first took for a proxy bug.

That pattern is how the Claude Tag API (beta, Claude Enterprise only) behaves. Once a request has been checked against its budget, reads or changes, the response carries three headers for that budget whatever its status:

* `anthropic-ratelimit-requests-limit`
* `anthropic-ratelimit-requests-remaining`
* `anthropic-ratelimit-requests-reset`

A request refused before the check gets none of them. That happens when its key, scope or headers are wrong, when the organization doesn't have the API (every request returns `404`), or when the organization isn't enabled for changes or has a restricted compliance configuration (an access error). The logger should treat the headers as optional, and read a blank row as a prompt to check credentials and access.